**Q: Claude Code finishes with a tidy summary of everything it changed, and honestly it reads very convincingly. Can our team treat that summary as the final sign-off?**

Treat it as Claude's account, not as a gate. Claude's summary of what it did is non-deterministic: the model decides what it says. If the summary is the last word, then Claude has the last word.

To place that authority elsewhere, use a deterministic control, one that you configure rather than leave to the model. For the last word on Claude Code's work, those controls are branch protection and a person who approves the merge. With either in place, the final decision doesn't depend on Claude's own report.